Claude Opus 5.6 and Claude Sonnet 5.6 have the same thinking setup: adaptive thinking, in which the model decides how much to think, is always on, and the effort parameter that steers it defaults to `medium` on the Claude API. Claude Haiku 5.5 shares the `medium` default and also has adaptive thinking. For Claude Haiku 5.5, however, the mode is not marked as always on.